**Decision guide: when Claude Code refuses a resumed Claude Security scan**

Typing `/claude-security continue the scan` starts `continue-scan.md`, a job recipe in the claude-security skill of the Claude Security plugin for Claude Code. Under it Claude asks no questions, creates no new report directory, and writes a report only where the recipe says to. It resumes the stopped scan by repeating the scan's `Workflow` call, and Claude Code may refuse that call. Claude follows none of the advice in the refusal and acts on its reason instead.

| Reason for the refusal | What Claude does |
|---|---|
| The run is still running | It stops nothing and waits for the result. |
| The run has not exited yet | It tells the user to type the command again in a minute, and stops. |
| The run's journal is not on disk | It says that it cannot see the scan here, that only the session that ran it can continue it, and that `claude --resume` reopens a closed session, and stops. |
| The user, permission mode or classifier did not allow it | It removes nothing, says the scan can still be continued once the call is allowed, and stops. |
| Anything else | It ends as "No way on". |

The missing-journal message is the same one Claude gives at the start if the last call's `args` and Run ID are not both visible whole in the conversation, at the call or in its stop notice.

"No way on" has Claude explain in its own words why the scan cannot continue. If the run directory, `runDir`, holds `votes.json`, earlier runs are recorded, so Claude carries out the original scan recipe's Delivery for that directory and relays the render's line on the candidates that were left. Without `votes.json`, it names the report directory and says it holds no report.

A resumed call that fails or is stopped counts as a new stop.